**Paired deltas in hillclimb eval reports**

A hillclimb report compares variants (a baseline and its modified successors, such as `v1`) across a set of eval cases. Each case may be run several times, and each run is called a rep. The hillclimb state schema (v2), the format of the `state.json` file from which `report.html` is rendered, expresses a variant's difference from a reference as a `PairedDelta`:

```ts
{
  mean:  number,
  ci_lo: number, ci_hi: number,
  n:     number,
  significant: boolean,
}
```

The calculation goes case by case. For every case that both variants contain, the variant's reps are averaged, the reference's reps are averaged, and the second average is subtracted from the first. That yields one delta per case. The `mean` field is the average of those deltas, and `ci_lo` and `ci_hi` are the bounds of a Wald confidence interval computed over them.

A case that only one side ran cannot be paired, so `n` counts just the cases found in both variants. The `significant` flag is true when zero lies outside the interval.

Pairing pays off in statistical power. The alternative is to look at two `SplitScore` objects, each holding one variant's aggregate score with an optional interval of its own, and see whether the intervals overlap. Those unpaired intervals include the variance between cases: some cases are simply harder than others. Subtracting within each case cancels that between-case variance. As a result, two variants can have overlapping unpaired intervals while their paired delta is clearly different from zero.